# Which URL, credential and workspace setting for a Message Batch?

The Message Batches API, which processes multiple Messages API requests in one submission, has curl examples for three platforms: the Claude API, Claude Platform on AWS and Google Cloud (Anthropic managed). All three use the model ID `claude-opus-5-5` and the header `anthropic-version: 2026-10-21`. Three things change between them: the URL, the authentication and the way the workspace is given.

**If you call the Claude API directly,** POST to `https://api.anthropic.com/v1/messages/batches` with `Authorization: Bearer $ANTHROPIC_API_KEY`. The example names no workspace.

**If you use Claude Platform on AWS,** the region is part of the hostname:

```
https://aws-external-anthropic.$AWS_REGION.api.aws/v1/messages/batches
```

The request is signed with AWS SigV4, and the workspace travels as a request header, `anthropic-workspace-id: $ANTHROPIC_AWS_WORKSPACE_ID`.

**If you use Google Cloud (Anthropic managed),** the URL path carries the project, the `global` location and the workspace ID:

```
https://claude.googleapis.com/v1/projects/$ANTHROPIC_GOOGLE_CLOUD_PROJECT/locations/global/workspaces/$ANTHROPIC_GOOGLE_CLOUD_WORKSPACE_ID/invoke/v1/messages/batches
```

The credential is a Google access token, obtained from `gcloud` and sent as a bearer token next to `Content-Type: application/json` and the version header:

```bash
-H "Authorization: Bearer $(gcloud auth application-default print-access-token)"
```

| Platform | Credential | Where the workspace goes |
|---|---|---|
| Claude API | Anthropic API key | Not given in the example |
| Claude Platform on AWS | AWS SigV4 signature | `anthropic-workspace-id` header |
| Google Cloud (Anthropic managed) | Google access token | URL path |

All three URLs end in `/v1/messages/batches`, and on Google Cloud that suffix comes after `/invoke`.